**Where Claude Desktop on 3P sends Anthropic-managed Google Cloud requests**

Requests from Claude Desktop on 3P go to the `global` location at `claude.googleapis.com` when the provider is Claude Models on Google Cloud (Anthropic managed), meaning Anthropic's Claude API billed through Google Cloud. An organization that has to choose an inference region needs Google Cloud's Agent Platform, the Google-managed service once called Vertex AI. For the Anthropic-managed provider, the destination stays the same when a configuration includes `inferenceVertexRegion` or `inferenceVertexBaseUrl`.